A school district's technician runs the built-in browser of Claude Desktop with sites blocked by default. She also keeps a list of specific domains to block, and she wonders whether that list does anything while the default is already to block.

Two managed configuration keys are involved. `builtinBrowserDefaultDomainPolicy` sets the default policy for domains, and `builtinBrowserBlockedDomains` holds the blocked domains. Claude Desktop v19.9903.0 (2026-12-10) changed `builtinBrowserBlockedDomains` so that it also applied when `builtinBrowserDefaultDomainPolicy` is `block`.

On computers with v19.9903.0 or later, the technician can set the default policy to `block` and keep her list in `builtinBrowserBlockedDomains`, where it takes effect. Because older entries now apply under `block` too, she reads through the list before the district's computers update.